A browser extension for summarizing long articles lets each user pick a Claude model and the platform that serves it. The developer wants to add one request-wide setting for reusing follow-up chat history and ship it to everyone unconditionally.

That setting is automatic prompt caching, a `cache_control` field at the top level of the request, and it is not supported on every Claude model or platform. Where it is missing, the field is rejected, and only explicit markers on content blocks can be used. The extension should check availability for each model and platform it offers and send the field only where it is supported.

For the remaining configurations, an explicit marker on the last content block of the newest turn covers the growing conversation:

```json
// Last content block of the last user turn
messages[-1].content[-1].cache_control = {"type": "ephemeral"}
```

Each later request then reuses the prior conversation prefix.